**Keeping Claude Code working until a task is really finished**

In a multi-step workflow, a developer may want Claude Code to carry on until a checklist is cleared, the tests pass or the generated code compiles. An end-of-session summary is another common goal. All of these call for a check at the moment Claude has finished its response and is about to wait for more input. A script running at that point can look over the output and send back JSON with `"continue": true` so that Claude does not halt. The hook event (an automatic trigger set in the settings files) for that moment is called Stop.